**Two uses of a `wrkspc_` ID on Claude Platform on AWS**

An ID such as `wrkspc_01AbCdEf23GhIj` names a workspace on Claude Platform on AWS and appears in two places. Inference and resource requests send it in the `anthropic-workspace-id` header. It also forms the resource segment of the workspace ARN:

```text
arn:aws:aws-external-anthropic:{region}:{account-id}:workspace/{workspace-id}
```

Workspaces are the primary IAM resource for Claude Platform on AWS, so AWS IAM policies reference this ARN to grant or deny access to specific workspaces.